`/claude-api latency-optimize` is a subcommand that runs a workflow for cutting the time per completed task in code that calls the Claude API. It takes many kinds of input. A user can invoke it bare, name an idea such as "try caching and a smaller model", ask a question, set a target such as "p90 under 10 s", request only options or links, or hand over an unattended search within a budget. Whatever follows the subcommand is treated as the request, and the workflow chooses the lightest response that serves it.